The tool search tool, when included in a Claude API request, rules out pre-declaring unavailable tools as deferred, because search can find a deferred tool and call it. An unavailable tool is kept out of `tools` entirely. On the turn it becomes available, it is appended with `defer_loading: true` and announced by a `tool_addition` block in an appended `role: "system"` message (beta `mid-conversation-tool-changes-2026-07-01`). That sequence also leaves earlier thinking blocks valid on models with preserved thinking, such as Opus 5.5+ and Claude Fable 5.2, which check those blocks against the tools and messages sent before them.